**`user.tool_confirmation` (Claude Managed Agents, beta)**

`user.tool_confirmation` is the event you send to a Claude Managed Agents session to answer a tool call that needs your confirmation. Put the tool call's event ID in `tool_use_id`, and set `result` to `"allow"` or `"deny"`. The ID parameter is `toolUseId` in Java, `toolUseID` in PHP, and `ToolUseID` in C# and Go. C# and Go also spell the second field `Result`. In this Python example, `event` is the tool call event read from the stream:

```python
client.beta.sessions.events.send(
    session.id,
    events=[
        {
            "type": "user.tool_confirmation",
            "tool_use_id": event.id,
            "result": "allow",
        },
    ],
)
```